Typing `@` in the dispatch input of Claude Code's agent view, the field at the bottom for describing a new task, brings up a list. In v2.1.203 that list began also including the launch repository's registered git worktrees that live inside its directory tree. The same release made a command that isn't available in agent view leave the typed text in the input. Agent view is in research preview.